**Choosing how to combine Claude and Slack**

The choice depends on where the conversation with Claude should happen. If a team wants Claude present in its Slack workspace, the product is Claude Tag, which one admin sets up a single time for everyone. If a person chats in claude.ai and wants answers informed by Slack channels, direct messages, and files, the feature is the Slack connector. Each option requires a Team or Enterprise plan. For the connector, the workspace must already have the Claude app in Slack.